An identifier that begins with `plugin_`, such as `plugin_01JyHfbRkZvD1gW7oTqXc3Ne`, is the ID of a Plugin in the Claude Plugins API. To fetch that Plugin, the string goes at the end of the Get Plugin URL:

```
GET /v1/organizations/plugins/plugin_01JyHfbRkZvD1gW7oTqXc3Ne
```

That last segment is the `plugin_id` path parameter. The request is possible for Claude Enterprise organizations without HIPAA readiness enabled, but not for Claude Platform (Claude Console) organizations.